No server setup is needed, and sign-in, a database, realtime, push notifications, scheduled jobs and AI arrive already built in: that is what one Claude marketplace listing on claude.com says about each project published with its plugin. The projects in question are apps, websites, dashboards and reports made from Claude, and the plugin whose listing makes the claim is Tiniest Cloud.